**Our remote MCP server's widget embeds a map. What does Claude Desktop on 3P need before it will display it?**

MCP App widgets from a remote managed server can show public websites, such as a map or a video player, starting with Claude Desktop 20.10192.0. Two conditions must both hold: the widget names the website's host in full, and `allowedEgressHosts` covers that host with an entry that isn't an object. If the key is unset, widgets display no websites at all.

The feature is unavailable in a HIPAA-ready organization on the Enterprise Admin Console. Adding a host also has a side effect: Claude's shell commands and Web Fetch can reach any host you add for a widget.